The onboarding notes at a robotics startup tell new engineers to paste a terminal command that lists Claude models with a beta feature switched on. Since the team installed version 2.0.0 of the `ant` CLI, which uses Claude API version `2026-10-21`, that command is out of date.

In this CLI version, the `ant models` commands no longer take the `--beta` flag. Requests that need a beta header go through the `ant beta:models` commands, where the flag is written the same way:

```bash
# Before
ant models list --beta "$BETA"

# After
ant beta:models list --beta "$BETA"
```

Only `models` changes to `beta:models`; the `list` subcommand and `--beta "$BETA"` stay as written. Any other `ant models` command that passes `--beta` needs the same change.